# How to become and remain a WG Member of an MCP group

These steps follow SEP-2149, the Model Context Protocol (MCP) group governance proposal created on 2025-01-15. It is Final and preserved as accepted, without later changes. The WG Member tier exists in Working Groups (WGs) and in those Interest Groups that choose to adopt it.

1. **Follow the work as an Observer.** Anyone interested can do this. Observers have read access, may attend meetings, and take a limited part in discussion.
2. **Contribute as a Participant.** Active contributors to group discussions can propose agenda items and take part in async votes.
3. **Keep it up over 3 months.** The participation must be sustained, and it must include meaningful contributions: code, spec text, reviews or documentation.
4. **Get nominated.** An existing WG Member or a Lead makes the nomination.
5. **Wait out the 7-day objection window.** The nomination requires that no Lead, Core Maintainer or Lead Maintainer objects in that time.

A WG Member is a sustained contributor with demonstrated expertise, and in Working Groups only, WG Members are counted for quorum. The fourth level, Lead or Facilitator, sets the agenda, facilitates and escalates.

**Staying active.** Continue contributing in good faith, and keep your name, organization and Discord name in the group's member list. After 3 consecutive months without participation, a WG Member is moved to emeritus status. Demonstrating renewed participation is the way back.

**A naming trap.** WG Member applies to one group. It is separate from the org-wide Member role on the MCP Contributor Ladder, which is defined in SEP-2148. You can hold WG Member status in a group without being an org-wide Member, and an org-wide Member need not be a WG Member anywhere.